Activity Feed reconciliation is the Claude Compliance API's fix for a 404 on a `claude_file_...` ID, provided the ID did not come from a message's `generated_files` array, which has its own fix based on looking up the chat. Compare the ID with recent `claude_file_uploaded` or `claude_file_deleted` activities. If the file was deleted, its content is gone. The activity records about it remain in the feed for the 6-year retention window.